Two separate questions arise about any line in a Claude app's prompt: does the model follow it, and does it drive cost? The second can be answered only by measuring cost, and a yes to the first does not settle it. The first is answered by tallying, instruction by instruction, the number of runs in which the model complied, which separates ignored text from scaffolding that is obeyed. That tally is called an engagement census.